**Which fields am I actually allowed to put under `platformOverrides` for an MCP server in Claude Desktop on 3P? All of them?**

Only a short list, and it depends on the kind of `managedMcpServers` entry. `platformOverrides` holds per-operating-system replacements under `win32`, `darwin` and `linux`.

- A local (`stdio`) entry can repeat `command`, `args`, `env`, `envHelper` and `envHelperArgs`.
- A remote or web search entry can repeat `headersHelper` and `headersHelperArgs`.

Set `headersHelper` in an override only if the entry itself sets it too. Review these blocks carefully, since a mistake under one operating system drops the server everywhere. Older app versions ignore the overrides altogether.